**Q: I set up a workload identity federation rule for our Claude API organization. How do I turn it on for one particular workspace through the API?**

Use the Add Federation Rule Workspace endpoint, which is part of the Claude API's beta organization endpoints. Its job is to enable a workload identity federation (WIF) rule for a workspace:

```
POST /v1/organizations/federation_rules/{federation_rule_id}/workspaces
```

The rule's ID goes in the URL, and the workspace you want goes in the JSON body as `workspace_id`. You authenticate with an OAuth access token that has the `org:admin` scope, since Admin API keys are not accepted here. Both the rule and the workspace have to belong to your organization, and the rule must not be archived.